**`max_concurrent_calls`**

`max_concurrent_calls` is an option that version 2.16.0 (2026-12-01) of the Anthropic Python SDK added to the session tool runner and the environment worker. With a value above 1, the calls of different session threads run concurrently. `None` has the same effect and sets no limit. When the option is left at its default, calls still run one at a time.